**Q: I want to rearrange how video is laid out in a Zoom meeting, and maybe draw something over the camera feed. Which part of the Zoom Apps SDK does that?**

That is the Layers API. In the Zoom Apps SDK it renders two kinds of output. Immersive mode is for custom video layouts, which matches your first goal. Camera mode is for virtual camera overlays, which matches your second. The zoom-apps-sdk skill in the Zoom plugin for Claude links to a Layers API reference at `references/layers-api.md` that covers rendering in both modes, and it offers one example for each: `examples/layers-immersive.md` for immersive layouts and `examples/layers-camera.md` for camera overlays.